**Refusing other organizations while Claude Desktop keeps working**

On a computer where Claude Desktop runs on the organization's provider, managed settings can make Claude Code refuse other organizations, though the sign-in stays optional. The administrator deploys `forceLoginOrgUUID` and omits both `enforceAnthropicSignIn` and `requiredMinimumVersion`. One more key is needed, or the settings that Claude Desktop hands to its sessions, such as the sandbox for Code sessions, are ignored by Claude Code. That key is `parentSettingsBehavior`, set to `merge`:

```json
{
  "forceLoginOrgUUID": "xxxxxxxx-xxxx-xxxx-xxxx-xxxxxxxxxxxx",
  "parentSettingsBehavior": "merge"
}
```